Because destroying an agent permanently archives whatever deployments it has, the Anthropic Terraform provider needs them moved before the agent goes away. Apply number one adds the new agent, switches off deletion protection on the old one, and redirects each deployment. Apply number two, run only after the first has succeeded, follows the removal of the old agent's resource block. The redirect is done in the deployment's `agent` argument; where that argument sets a `version`, update it as well.